`ResourceAddParams`, from `com.anthropic.models.beta.sessions.resources`, is the request object for attaching one more file to a Managed Agents session that is already open. Its builder method `.betaManagedAgentsFileResourceParams(...)` wraps a `BetaManagedAgentsFileResourceParams` that carries the uploaded file's ID. In the Anthropic Java SDK it is the second argument of the beta call `client.beta().sessions().resources().add(...)`, after the session ID.

```java
import com.anthropic.models.beta.sessions.resources.ResourceAddParams;

var resource = client.beta().sessions().resources().add(session.id(), ResourceAddParams.builder()
    .betaManagedAgentsFileResourceParams(BetaManagedAgentsFileResourceParams.builder()
        .fileId(file.id())
        .build())
    .build());
```